To get only the configuration lines from a `.claude/plugin-name.local.md` file in bash, a script can select the range between the `---` lines, delete the marker lines and print the rest:

```bash
sed -n '/^---$/,/^---$/{ /^---$/d; p; }' "$FILE"
```

The result is the YAML frontmatter without its delimiters, ready for field lookups. Two Claude Code plugins rely on this technique in their hooks: multi-agent-swarm, in `hooks/agent-stop-notification.sh`, and ralph-loop, in `hooks/stop-hook.sh`. Both store the output in a variable named `FRONTMATTER`.